Scattered `println!` lines surround every Claude call in a bike-share rebalancing service. One engineer wants to read the traffic in a terminal, and another wants the calls to appear in the team's tracing dashboard.

The Anthropic Rust SDK (beta) has a route for each. Its logs go through the `tracing` crate. Each request and response becomes visible once the program adds a subscriber, the component that outputs those logs, and runs with `RUST_LOG=anthropic=debug` set:

```rust
tracing_subscriber::fmt::init();
```

The second route is OpenTelemetry. With the `opentelemetry-0_33` Cargo feature turned on, the SDK emits one span per request to the tracer provider that the application registers:

```bash
cargo add anthropic --features opentelemetry-0_33
```

Registering that provider is the application's job, and the docs.rs reference for `telemetry` shows the setup.